**The session creation check on web tool domains**

The check at session creation in Claude Managed Agents (beta) compares an enabled web tool's `allowed_domains` entries with the `allowed_hosts` list of a `limited` environment. An entry outside `allowed_hosts` makes the request fail with a 400 error, and a session update that adds such an entry fails the same way. Sessions that a deployment starts, on its schedule or by a manual run, are created anyway. In those sessions the tool returns nothing from hosts outside `allowed_hosts`.